**Network rules for the container that runs the browser**

Oskar, a platform administrator, receives a browser container for a Claude agent. It has open outbound access, and its debugging port is reachable across the office network. The developers say their code already filters requests.

For a browser driven by the Anthropic Python SDK's browser toolset, code-level filtering needs a backstop, because request interception in the driver does not see every request. Oskar puts egress rules (limits on outbound traffic) on the browser's container, allowing only the hosts the task needs.

The port is the second problem. An open DevTools port is unauthenticated full control of the browser, and it bypasses the URL and file policies and the `confirm` approval callback. Only the host of the model loop, the process that calls Claude and runs the toolset, should be able to reach it. Both steps come before running a driver against anything but a throwaway profile.